Dependencies are frozen until a mobile game studio's next launch, and the platform lead has refused an SDK bump. Meanwhile a tools engineer needs an agent that checks 500 quest scripts in parallel. Her idea is a TypeScript cast that makes the compiler accept a setting it doesn't recognize.

The setting is the `multiagent_20261001` block, which enables dynamic workflows in Claude Managed Agents (beta). An older SDK should not be forced to accept the block or the `workflow_run.*` events through casts or a silenced type checker. When an upgrade is declined, or no release has the types yet, the request is built with cURL or `ant` instead, carrying the same block:

```json
"multiagent": {"type": "multiagent_20261001", "workflows": {"type": "enabled"}}
```

She leaves a note to upgrade once the freeze ends, and then switches to the SDK's own `BetaManagedAgentsMultiagent20261001Params` type.